# Self-test: provisioning EFS workspaces through the Admin API

These exercises concern customer-owned storage in the Enterprise Frontier Safeguards (EFS) beta, which stores a workspace's Sealed Safety Data in your own Amazon S3 bucket.

**1. A Go service should create workspaces that start out with the bucket attached. What does it send?**
It sends a Create Workspace request with the settings of an attach request. The field is `inference_data_privacy`, spelled `InferenceDataPrivacy` in Go and C# and `inferenceDataPrivacy` in Java and PHP. The workspace uses EFS even in an organization with Legacy Zero Data Retention (ZDR), though the attach isn't effective at once.

**2. The call returns `authorization_check_unavailable`. Does the workspace exist?**
No. Wait for the seconds given in `Retry-After`, then resend. `grant_required`, `approval_required`, `baa_confirmation_required`, `human_review_on_with_external_storage` and `transcripts_storage_required` also leave no workspace behind.

**3. What does `baa_confirmation_required` ask for?**
The organization has a Business Associate Agreement (BAA). The fix is in the Claude Console: turn on EFS and select the checkbox about protected health information.

**4. An attach to an existing workspace returns `workspace_policy_violation`. Who refused it?**
The organization's own policy did, for instance because it requires Anthropic Human Review.

**5. On Claude Platform, a Messages API request to a newly attached workspace gets a 503 with `storage_not_ready`. Did setup fail?**
Not necessarily, since this can happen during the wait even after a successful setup. Retry in a minute.

**6. Thirty minutes after a workspace got its first bucket, no objects have appeared. Is it time to escalate?**
Not yet. The change usually applies within 10 minutes but may need longer. Contact the Anthropic account team if `slab/` and `safeguards-data/slab/` still have no new objects 4 hours after the change.